A client has sent Priya, a freelance marketer, a web link to a design and asked her to continue the work in Canva. She uses Claude throughout her day and would like to bring the design in from there, then confirm whether it has arrived.

Two tools in the Canva connector for Claude match these steps. The first, `import-design-from-url`, imports a design from a URL, meaning a web address like the one her client sent. The second, `get-design-import-from-url-status`, checks the status of that import. Starting the import and checking on it are therefore separate tools, so her second question has its own answer. Both are among the 17 tools on the connector's Claude marketplace listing, where the "Add to Claude" link lets her add it.